**Troubleshooting: secret rotation fails with `credential_read_only`**

*Applies to the Claude Tag API (beta, Claude Enterprise organizations only).*

**Symptom.** A job that rotates secrets sends an update to a credential in a Claude Tag Bundle:

```
POST https://api.anthropic.com/v1/organizations/claude_tag/bundles/{bundle_id}/credentials/{credential_id}
```

The response is `400` with `credential_read_only`. The same job created this credential through the API, and earlier rotations worked.

**Meaning.** The credential's `read_only` field is now `true`. The API can fetch such a credential, but it rejects both updates and deletes. Having created the credential through the API gives no protection: a change that someone makes in claude.ai can turn it read-only, and from then on the API can't rotate its secret.

**What to look for in claude.ai.**

1. A setting that the API lacks. Someone may have limited the credential to certain HTTP methods, given it another port, or added extra JWT claims. Any setting of that kind makes the credential read-only.
2. A state in which Claude can't use the credential. One that is waiting for approval, or one that isn't enabled in claude.ai, is read-only too.

**A misleading clue.** A `GET` on the same URL returns `path_prefixes` as `null`. This does not show that the paths were erased. The API never reveals which paths a read-only credential matches, and the field is always `null` for these credentials. The real paths are visible in claude.ai.

**Resolution.** Ask a person to make the change in claude.ai, which is where read-only credentials are edited and deleted. Deleting the credential through the API in order to recreate it is not a way around the error, because the delete request returns the same `400` with `credential_read_only`.